**Turning on the Analytics API in Claude for Government**

The Analytics API, a beta API for token usage and estimated cost, is off by default. Enabling it takes two steps:

1. In the organization admin portal, open **Settings > Config**, expand **Analytics API** under **Admin Console**, turn on its switch, and click **Save changes**.
2. Create an admin API key with **Usage and cost reports** selected.

When the setting shows **Locked by your tenant**, a tenant administrator is the only person who can change it.